Whichever chart the registry happens to serve is what a Claude Enterprise MCP tunnel deployment receives after either of two mistakes. One is setting `targetRevision` to a version on Argo CD 3.1 or later. The other is letting a script pass Helm a blank value after the `@` in `tunnel:<chart-version>@<chart-digest>`, a case in which the script needs to halt instead of continuing. Both mistakes drop the same safeguard, the chart digest that you verified.